Newly promoted to head litigation at her company, a lawyer realizes nobody ever wrote down when a dispute is serious enough to report upward. She expects to get stuck when setup asks. The `cold-start-interview` skill in the litigation-legal plugin (anthropics/claude-for-legal) anticipates this. Its tone is "socratic, not checklist." If the user lacks an articulated risk framework or reporting threshold, Claude is told to name the gap instead of rushing past it. It then offers two options: think it through now, or leave a `[PLACEHOLDER]` in the practice profile CLAUDE.md to fill later. The skill's reasoning is that, for a user without a written framework, the interview is often the thing that forces articulation. She can work out a threshold in the conversation or leave it for later.